Sam, a freelance web developer on a Claude subscription, often steps away from Claude Code for half an hour to take client calls. He is about to exhaust his included usage and continue on purchased usage credits, and he wants his cached conversation to survive those breaks as it has so far.

While a subscription user is within included usage, Claude Code automatically requests the 1-hour prompt cache TTL (the time cached content lasts) on the main conversation, with no setting needed. To keep the 1-hour TTL while drawing on usage credits, Sam sets `ENABLE_PROMPT_CACHING_1H` in `~/.claude/settings.json`:

```json
{
  "env": {
    "ENABLE_PROMPT_CACHING_1H": "1"
  }
}
```

He should weigh the cost first, since 1-hour cache writes are billed at a higher rate than those with the default 5-minute TTL.